**Once self-hosted Claude Managed Agents is installed on Kubernetes, is it set-and-forget, or does something quietly stop being valid later?**

Two credentials expire, and you need to renew each one before its date. The environment key is valid for 365 days. The certificate of the dispatcher is valid for 825 days; the dispatcher is the component of the `cma-sandboxes` Helm chart that polls the server for work and gives each session its own sandbox pod. The two lifetimes differ, so track two separate deadlines. The procedures differ too: the key that the charts created is renewed by running the server chart's `helm upgrade` in the key's last 60 days, and the certificate is renewed by repeating the install commands that created it. Both end with a dispatcher restart.